Treat this link as a secret, and open it no later than an hour after receiving the token that fills it in:

```text
https://portal.anthropic.com/partner-login/aws#applicationToken=<application token>
```

It continues a company's application to offer Enterprise Frontier Safeguards (EFS) to its end customers as a platform on Amazon Bedrock. The placeholder is replaced with the `applicationToken` found in the response of the AWS CLI command that begins the application, `start-trusted-access-program-account-application`:

```bash
aws bedrock start-trusted-access-program-account-application \
  --program-identifier anthropic-efs-platform \
  --region us-east-1
```